A site reliability engineer copies a marker string from the Claude Cookbook's scheduled repository reviewer notebook, searches the cron job's log for it, and finds nothing, even though the reviews are running. The search term is wrong for that log.

This Python Claude Agent SDK recipe has two runners with different marker lines, the greppable lines that report how a review ended. The notebook, where cycles are run by hand, prints lines such as `REVIEW-CYCLE-COMPLETE` and `REVIEW-CYCLE-INCOMPLETE`. The companion script that runs on a schedule, `scheduled_review.py`, says `REVIEW-RUN` where the notebook says `REVIEW-CYCLE`.

The notebook's markers never appear in a scheduled log, so an alert or search built on `REVIEW-CYCLE` matches nothing there. Her search over the script's output should look for `REVIEW-RUN`.